**Before I pitch automating Claude Tag Bundles to my manager: who is eligible, and how mature is the API?**

Eligibility is narrow. Only Claude Enterprise organizations can use the Claude Tag API, and the endpoints for Bundles (named sets of access that you attach to Slack channels or workspaces) belong to that API. Its status is beta, and the beta header that goes with it is `experimental-claude-tag-2026-10-21`. So the first thing to confirm for your pitch is that your company is a Claude Enterprise organization. If it isn't, the calls that find Bundles, attach them, change their instructions, and detach them aren't available to you.